The founder of a grant-writing tool is estimating monthly costs. Her TypeScript backend uploads funding guidelines to Claude, lists them often to refresh a sidebar, and removes outdated ones. She has been rationing those calls out of worry about the bill.

The worry is aimed at the wrong calls. With the Claude Files API, which stores files so that Messages API requests can reference them by `file_id`, file operations such as upload, list and delete are free. In the Anthropic TypeScript SDK (0.119.0 or later, no beta header) those are `client.files.upload`, `client.files.list` and `client.files.delete`.

The charge arises when file content is used in a message. If a `client.messages.create` request includes a document block with `source: { type: "file", file_id: uploaded.id }`, where `uploaded` is the upload result, that content is billed as input tokens. Her estimate should count those requests.